Comparing candidate designs in a trade study takes four kinds of input: the things that matter, how much each matters, the designs under comparison, and a rating of every design on every measure. Arranged as a matrix, these are the criteria (mass, cost, stiffness, lead time, serviceability, manufacturability, thermal performance and the like), the weights (usually percentages that total 100), the options (frequently variants from the `design-space-explore` skill) and the scores. Anthropic's Claude for Manufacturing plugin builds its whole trade-study-report skill on this four-part matrix.